`mcp_servers` is an array on the agent object that Create Agent (`POST /v1/agents`) returns in the Claude API's Managed Agents beta. It lists MCP servers. In the sample response, an entry has three fields: a `name`, a `type` set to `url`, and the server's address in `url`.

```json
"mcp_servers": [
  {
    "name": "example-mcp",
    "type": "url",
    "url": "https://example-server.modelcontextprotocol.io/sse"
  }
]
```